Omar uses an agent team in Claude Code, and teammates sometimes finish their turn and go quiet with lint errors left behind or a promised file never written. He has been checking each result by hand.

A `TeammateIdle` hook automates that check. The event runs when an agent team teammate is about to go idle after finishing its turn, so it suits quality gates such as requiring passing lint checks or verifying that output files exist. When the script exits with code 2, the teammate receives the stderr message as feedback and continues working:

```bash
#!/bin/bash

if [ ! -f "./dist/output.js" ]; then
  echo "Build artifact missing. Run the build before stopping." >&2
  exit 2
fi

exit 0
```

`TeammateIdle` hooks don't support matchers, so Omar's script fires on every occurrence and cannot be narrowed in the configuration.